**Q: My Zoom Team Chat bot already answers questions. How would it learn that a meeting has begun so it can tell people in chat?**

Subscribe to Zoom meeting events through webhooks, then post a notification in Team Chat. The Zoom plugin's "AI-Powered Team Chat Bot with LLM Integration" use case, in anthropics/knowledge-work-plugins, shows this as an advanced multi-skill integration. Here is its handler, with the notification call left out:

```javascript
app.post('/meeting-webhook', (req, res) => {
  const { event, payload } = req.body;
  
  if (event === 'meeting.started') {
    // Notify in Team Chat
  }
  
  res.status(200).send();
});
```

The route is `/meeting-webhook`. It reads `event` and `payload` from `req.body` and acts only when the event is `meeting.started`. Because `res.status(200).send()` sits after the `if` block, other events also receive a 200 response.